Requests for a report page, a dashboard or several charts arranged together are meant to trigger a particular agent in the Allium plugin, a blockchain data plugin listed in the Claude marketplace. Working from existing queries, the agent either makes a new Allium Explorer dashboard or updates a current one. The listing gives its name as `dashboard-builder`.